**Test connection passes, but every message fails**

When Test connection succeeds in Claude Desktop and yet no message goes through a proxy or gateway, one cause is the certificate that the proxy or gateway relies on. A trusted root or intermediate certificate is rejected by sessions if it lacks the certificate authority marking or is restricted to some other use. An administrator resolves this by adding a reissued certificate and deleting the old copy afterward. The stricter check arrived as a breaking change on 2026-12-15, in Claude Desktop v19.28495.1.